CMEK setup can have an effect beyond encryption. Customer-managed encryption keys (CMEK) let Anthropic encrypt certain data at rest that Claude stores with a key held in the customer's AWS KMS, Google Cloud KMS, or Azure Key Vault. The act of attaching that key can also turn on Access Transparency. Its scope is either the whole organization or a single workspace.